The string form of `fallback_credit_token` selects the default failure behavior of fallback credit, the Claude Messages API beta for cheaper retries on another model after a refusal. If the token fails, the retry returns a 400 error rather than an answer, and your own code can handle that error. This Python call, where `token` came from the refusal's `stop_details`, uses the string form:

```python
response = client.beta.messages.create(
    model="claude-opus-4-8",
    max_tokens=1024,
    cache_control={"type": "ephemeral"},
    messages=messages,
    fallback_credit_token=token,
    betas=["fallback-credit-2026-07-01"],
)
```